The discover-brand skill in Tribe AI's Brand Voice plugin sorts its Notion queries into three groups. Direct brand searches are "brand guidelines", "style guide", "brand voice", "tone of voice" and "messaging framework". Sales and marketing content is sought with "pitch deck", "sales playbook", "email templates", "value proposition" and "competitive positioning". Operational brand content is sought with "brand update", "rebrand", "launch messaging", "press release template" and "social media guidelines".